**Q: What's the breakpoint budget per request in Claude prompt caching, and how would a knowledge-base assistant use it?**

You get four per Messages API request. A cache breakpoint is a `cache_control` marker on a block, and it closes off a segment of the prompt for caching. A research assistant backed by a document knowledge base has four natural places to put them:

1. The last tool definition, which caches all the tools.
2. The reusable system instructions, which rarely change between requests.
3. The RAG context, meaning the retrieved knowledge base documents.
4. The final user message, which caches the conversation history incrementally as it grows.

Each part of the prompt then has its own cache segment. You can update the documents, for instance, without invalidating the cached tools or instructions.